**Keeping a long agent conversation inside the context window**

An AI agent built on the Claude API can only continue while its conversation fits in Claude's context window. On a long task, the agent therefore needs a way to shorten that conversation as it goes. One way is to have Claude summarize the older messages and put that much shorter summary where they were. The Claude API feature that does this is called server-side compaction. It is in beta and requires the header `compact-2026-09-04`. Details that the summary omits are lost to Claude.